# How to add an MCP connector server partway through a Claude API conversation

This procedure brings in an MCP server's tools after a conversation has started, without editing the `tools` array. It relies on two betas. `inline-tools-2026-09-15` lets an appended `role: "system"` message define tools through a `tool_addition` block, and `mcp-client-2026-09-15` lets that definition be an MCP toolset.

**1. Check the platform.** `mcp-client-2026-09-15` is offered on the Claude API and on Claude Models on Google Cloud (Anthropic managed).

**2. Set the headers.** Send both betas. If the application already sends `mcp-client-2025-11-20`, swap it for `mcp-client-2026-09-15`, which includes the older one.

**3. Split the configuration.** Connection details for the server remain in `mcp_servers`. In the appended system message, the `tool_addition` block's `tool` is `{"type": "tool_definition", "definition": {...}}`, and the `definition` is an `mcp_toolset`.

**4. Expect listing blocks at the start of the response.** Whenever the API fetched a server's tool list for a response, that response opens with `mcp_tool_listing` blocks, one for each server fetched. Code that takes `content[0]` as the answer has to step past them. In Python, with `content` as the parsed JSON content list of the response:

```python
reply_blocks = [b for b in content if b["type"] != "mcp_tool_listing"]
```

**5. Store the unfiltered message.** Use the filtered list only for reading the reply. The assistant message that goes back in the history must be the one that arrived, listing blocks and all.

**6. Keep the header on.** Every request that carries an `mcp_tool_listing` block needs `mcp-client-2026-09-15`. With the blocks and the header in place, later requests reuse the recorded tool list instead of asking the server again.